Local files can be lost when a Rust program stores Claude's output under whatever name the output arrived with. Take a project folder that holds a hand-edited `summary.txt`: if Claude creates a file with that name and the program reuses the name as its destination, the edited copy is overwritten. The safe habit with the Files API in the Anthropic Rust SDK is to select the target path yourself and hand it to the final call of the download chain, `save_to`:

```rust
client.files().download(file_id).await?.save_to(path).await?
```